Run threads are created and archived by the server in Claude Managed Agents (beta). A workflow run executes a program that the agent wrote to run many agents, and each of those agents gets a session thread when the workflow needs it. The server archives every such thread no later than the end of the run, so you don't need to archive them yourself. Archiving doesn't remove a thread from the thread list: it remains there with status `terminated`.